**Getting past the compliance message in a DM with Claude**

In a Slack DM or on Claude's Home tab, Claude Tag's message about restricted compliance settings depends on the organization your own Claude account is connected to, whereas in a channel it depends on the workspace's paired organization. The fix works only if you are also a member of a Claude organization that has no restricted compliance configuration. In that case you reconnect with that organization active, after first going to Claude's Home tab and clicking **Disconnect**.